**Copy edit: launch text for a product that runs Claude Code**

A company named Harbor ships agent infrastructure with Claude Code preinstalled. Here is how its draft launch text fares against Anthropic's rules for customers that offer Claude Code in their products.

| Draft line | Verdict | Reason |
|---|---|---|
| "Harbor workspaces have Claude Code preinstalled." | Keep | An accurate plain-text statement that a product has Claude Code preinstalled, or runs it, is allowed. |
| "Introducing Harbor Claude Code Cloud." | Rename | The Claude Code and Anthropic names and logos can't be part of your product, feature, or company name. |
| Harbor's logo combined with Anthropic's logo | Remove | Neither the names nor the logos may appear in your own logo. |
| "Built in partnership with Anthropic." | Remove | The names can't be used to suggest that Anthropic built, endorses, or is partnered with the product. |
| "Claude usage is included in your Harbor bill." | Change the plan | A customer may not pay for, resell, or intermediate Claude usage on end users' behalf. |
| "Runs our customized Claude Code build." | Change the plan | The binary must not be modified. |
| "Sign in to Claude Code with your own Claude subscription." | Keep | End users may sign in to the unmodified binary with their own subscription, including on a platform that hosts it under Anthropic's conditions. |

The two "Change the plan" rows come from the conditions for preinstalling or running Claude Code in a product or service. Unless Harbor and Anthropic have mutually agreed otherwise, Harbor must meet both and agree to the Commercial Terms of Service. Should Harbor want some other use of Anthropic's names or logos, Anthropic's Trademark Guidelines govern it and Anthropic's written permission is required.